**Checking plan usage and branching sessions from VS Code**

All users of Claude Code in VS Code could fork a session or rewind it once version 2.1.19 enabled those functions on January 23, 2026. Seeing how much of the current plan had been used became possible in VS Code slightly earlier, with version 2.1.14 on January 20, 2026. The command added for that purpose was `/usage`.